**Briefing: what the probes found at the fictional web shop**

*Subject.* The example `STACK.md` in `examples/run1-webshop` of anthropics/oncall-kit, generated 2026-06-02 for a made-up shop's #checkout-oncall channel. The file binds on-call capabilities to connections or channels, and each binding carries the result of a probe, meaning an actual attempt to use it.

*Results.* There are seven capabilities, and six of them passed with ✅, the mark for success.

- `metrics`: the probe listed dashboards on the Grafana connection and read checkout.* series.
- `logs`: a test query ran on the CloudWatch Logs connection.
- `code`: CODEOWNERS and recent PRs were read through the GitHub connection.
- `alert-channels`: membership was confirmed in both #payments-alerts and #checkout-oncall.
- `deploys`: the #releases channel was readable.
- `incidents`: for threads in #checkout-oncall, the result was "can read + post to records".

The seventh capability, `pager`, bound to the Opsgenie connection, is marked ⚠️. That symbol denotes a partial failure, and a result of that kind is carried into the file's Gaps section. In this case the probe read the last 5 incidents, and its attempt to list services got a 403.

*Access.* The file closes with a section titled "Access posture", which declares the bindings read-only and lists whichever ones are exceptions. The fictional shop lists no exception, and the section's wording is "All bindings are read-only except: none."